A harness-written token budget is text in the prompt that states the task's budget and how much remains. It should not be confused with task budgets, a beta feature of the Claude API. The size of the displayed budget influences how much Claude Fable 5.2 spends. When Anthropic removed a large one on coding tasks at `high` and `xhigh` effort, cost fell and performance was equivalent. That testing did not include the task budgets feature. Run your own tasks without the text to compare.